# Decision guide: checking the suggested nf-core command

In the nextflow-development skill of Anthropic's bio-research plugin, the `sra_geo_fetch.py samplesheet` command does three things. It creates a samplesheet in the format the target nf-core pipeline requires, displays a suggested genome reference, and shows a suggested command such as:

```
nextflow run nf-core/rnaseq \
    --input samplesheet.csv \
    --outdir results \
    --genome R64-1-1 \
    -profile docker
```

The skill's GEO/SRA acquisition guide marks this moment as a decision point with three questions to confirm before running anything.

**Is the suggested pipeline correct?** The skill auto-detects it from the library strategy, the type of sequencing experiment. If the data is RNA-Seq, ATAC-seq or WGS/WXS, expect nf-core/rnaseq, nf-core/atacseq or nf-core/sarek respectively. These three are fully supported with configs, samplesheet generation and documentation. If the data is ChIP-seq, Bisulfite-Seq, miRNA-Seq or Amplicon, the suggestions are nf-core/chipseq, nf-core/methylseq, nf-core/smrnaseq and nf-core/ampliseq, and each needs manual setup following the nf-core documentation.

**Is the genome reference correct for the organism?** Compare the `--genome` value with the species. For fruit fly (Drosophila melanogaster) the skill suggests BDGP6, for Caenorhabditis elegans WBcel235, for zebrafish (Danio rerio) GRCz11, and for Arabidopsis thaliana TAIR10.

**Are additional pipeline options needed?** Decide whether the suggested command lacks anything the analysis requires.

Once the three answers are settled, work returns to the main SKILL.md workflow at Step 1: Environment Check, which leads on to pipeline execution.